A trip-journal app on the Claude API opens each conversation with a user message stating the date and the traveler's location. To keep it current, the code overwrites that message before every request, and the model's earlier reasoning stops verifying.

This is the preserved-thinking break `first_message_rewritten`, with kind `blocks_modified` or `blocks_removed`, often with `system` in `sections`. Replayed `thinking` blocks must pass a prefix check confirming that the conversation before them is unchanged, and the opening message is part of it. Environment details, instructions, or a session date rebuilt from live state all trigger the break. The `prefix_diff.py` diff script shows `messages[0] (user) content[j] changed at char N`.

Announce the context once and freeze it. When the traveler reaches a new city, append a message describing that change. Moving text out of a running conversation's opening message is not a repair; it causes the same break.